# Incident review: lost reasoning blocks in a streaming chat service

**Background.** The service calls Claude Opus 5.5 on the Claude API. Opus 5.5 is a model with preserved thinking, where earlier thinking stays valid as long as the content in front of it is resent unchanged. Changing the system prompt, the tools, or an earlier message can invalidate the thinking after it. Such a request fails the prefix check and can get a 400 error.

**First cause.** The stream parser discarded thinking blocks whose text was empty, treating them as unfinished. They were complete, because the `signature` of such a block holds the reasoning in encrypted form. Each response's whole `content` array has to go back in its original order. Serializers and filters can do the same damage as stream parsers. A turn that holds a `fallback` block follows a separate rule.

**Second cause.** Middleware attached the open document's name to the outgoing user message, but the database saved only the words the user typed. On the following request, different content stood before the same thinking. Context that code adds to a message must be stored with that message.

**Third cause.** The current date was written into `system` on every request.

**Repairs.** The service now builds `system` and the first message once and resends them untouched. A changed value travels in its own text block of the outgoing user message, after any tool results. It is stated only when it changes, and it then stays in place:

```json
{
  "role": "user",
  "content": [
    { "type": "text", "text": "Environment update: the date is now March 3." },
    { "type": "text", "text": "Draft this week's agenda." }
  ]
}
```

Every later update to tools, instructions, or context is added at the end of the conversation and kept there.